**Scope creep on Claude Fable 5.1**

Scope creep means work delivered beyond what a task requested. Claude Fable 5.1 sometimes shows it when implementing an open-ended feature: it might fix nearby code, extend behavior that the task never mentioned, or commit more test files than the change warrants. The model responds well to being told explicitly what to leave out. With Anthropic's instruction for this purpose, unrequested additions and committed test code drop substantially, and task success shows no measurable change.